A product lead at a software company runs a support bot split across seven cooperating agents and wonders whether each one earns its place. She wants to see what a finished review of such a system looks like before ordering one.

Anthropic's single-agent-loop-kit repository on GitHub has one. In its support-desk example, the "as-tool" example run includes `plan/PLAN.md`, a single loop plan that Claude Code wrote from an audit dated 2026-10-09. The plan goes through every agent of the example's multi-agent support app and assigns a verdict: `main` for the agent that becomes the single loop, `merge:<agent>` to join it with another, `fold`, `as-tool` or `keep`. Each row also carries a one-sentence reason, the evidence (file and line references or trace figures) and a confidence level. Six of the seven rows are rated high, and diagnostics is rated medium.